The Anthropic Terraform provider's "Resource belongs to another organization" error, raised after `organization_id` and the credentials are switched to a different organization, has two ways out. One is to use the first organization's credentials and `organization_id` again. The other is to run the command below and then create or import the resource in the new organization.

```sh
terraform state rm
```